The Windsor.ai for Shopping Feeds plugin for Claude puts eight data sources on one server. They are Meta Ads, Google Ads, Google Analytics 4, Google Search Console, Google Merchant Center, Shopify, Microsoft Ads (Bing Ads) and WooCommerce. The connector that comes with the plugin is named Windsor Shopping, and the address it connects to is mcp.windsor.ai.